Disappearing from view is different from being deleted. After data-handling settings, such as those of a HIPAA-ready Enterprise plan, stop an organization from saving attestation comments in claude.ai, written answers saved earlier vanish from the Security posture page yet remain in Anthropic's storage. A sign of one can be a new attestation to the same security control that will not save, since the page usually, but not always, refuses in order to protect the text. Such text is a hidden comment.